**The AI summary is running in my Zoom meeting app. How do I stop it later from a button?**

Keep the handler that arrives when the summary starts. In the Zoom Meeting SDK for Windows, `onSmartSummaryStateStarted` delivers an `IMeetingStopSmartSummaryHandler*`, which is `nullptr` if the current user can't stop Smart Summary. The example in the partner-built Zoom plugin of Anthropic's knowledge-work-plugins repository stores that pointer in a member named `m_stopHandler`. Its `StopSummary()` method calls `StopSmartSummary()` only if the stored handler is non-null, and then it resets the pointer to `nullptr`.

```cpp
void OnSummaryStarted(IMeetingStopSmartSummaryHandler* handler) {
    m_stopHandler = handler;
}

void StopSummary() {
    if (m_stopHandler) {
        m_stopHandler->StopSmartSummary();
        m_stopHandler = nullptr;
    }
}
```